Messages name a Claude Files API file by its ID. In Java, that ID comes from `id()` on the `FileMetadata` of the upload, and it has to be placed in a document block. The Anthropic Java SDK method that receives it is `fileSource`, on the builder of `DocumentBlockParam`, a class imported from `com.anthropic.models.messages`. The reference stops working once the file expires.

```java
FileMetadata meta = client.files().upload(
    FileUploadParams.builder().file(Paths.get("/path/to/doc.pdf")).build());
DocumentBlockParam block = DocumentBlockParam.builder()
    .fileSource(meta.id())
    .build();
```